**Release status of the Claude Tunnels API**

The Tunnels API, the part of the Claude API that includes the Archive Tunnel endpoint for MCP tunnels (`POST /v1/tunnels/{tunnel_id}/archive`), is in research preview. Under that status it may change without a deprecation period. Archive Tunnel shares the status, so its behavior can change on the same terms. Calls to the Tunnels API also require the `anthropic-beta: mcp-tunnels-2026-06-22` header.